Change can reach an AI governance program from outside, as a new regulation, or from inside, as practice drifting away from policy. The AI Governance plugin (`ai-governance-legal`) in Anthropic's claude-for-legal repository assigns a separate tool to each direction. For internal practice drift, the tool is `policy-monitor`. For a regulation coming in, the tool is the gap check, `reg-gap-analysis`.